# Restricting Claude Code models with `availableModels`

Administrators control which models Claude Code users can select by setting `availableModels`, an allowlist, in managed or policy settings. This configuration allows the Sonnet and Haiku families:

```json
{
  "availableModels": ["sonnet", "haiku"]
}
```

## What an entry can be

Each entry takes one of three forms:

* A model family, such as `sonnet`
* A version prefix, such as `claude-sonnet-4-5`
* A full model ID, such as `claude-sonnet-4-5-20250929`

A version prefix also matches later IDs that add another segment to it. The entry `claude-fable-5` therefore permits Fable 5, Fable 5.1, and Fable 5.2, while `claude-fable-5-1` permits only Fable 5.1.

## What the list governs

The main session model is subject to the allowlist whichever way it is chosen: the `/model` command, the `--model` flag, the `ANTHROPIC_MODEL` variable, the `model` setting, `ANTHROPIC_DEFAULT_MODEL`, or the model restored when a session resumes. Aliases stay inside the list as well. `ANTHROPIC_DEFAULT_OPUS_MODEL`, `ANTHROPIC_DEFAULT_SONNET_MODEL`, `ANTHROPIC_DEFAULT_HAIKU_MODEL`, and `ANTHROPIC_DEFAULT_FABLE_MODEL` cannot point an allowed alias at a model the list excludes.

Several selections outside the main session are also covered:

* **Subagents and teammates**: the `model` field in subagent frontmatter, the Agent tool's `model` parameter, agent team teammate models, and `CLAUDE_CODE_SUBAGENT_MODEL`. On v2.1.197 and earlier, the model picker in the `/agents` wizard is covered too.
* **The advisor**: the `advisorModel` setting and the `--advisor` flag.
* **Background agents**: the model selected in the dispatch picker.